An infrastructure engineer at an architecture-software firm serves drawing files to Claude through a proxy that gzips responses and sometimes bounces requests to another address. Downloads fail, and large ones sometimes don't finish.

The firm's connector, listed in Claude's Connectors Directory, returns files with the experimental MCP extension File Uploads and Downloads (`io.modelcontextprotocol/files`). Three rules for the storage that serves a download apply to her setup:

* **Encoding**: send the file uncompressed, so the gzip step has to go.
* **`ETag`**: send the same strong `ETag` in each response if the storage can. Without it, Claude might not finish a large download.
* **Status**: a redirect fails the download, and so does any status other than `200` (whole file) or `206` (a requested range).

She points the download target's `url` at the address that responds with the file itself, on an approved host, and turns compression off for that path.